A successful image pull or chart install tells an operator nothing about whether an MCP tunnel release in Claude Enterprise was signed, because Docker, Argo CD and Helm all skip that check. Whoever runs the tunnel therefore verifies signatures separately, before any install or upgrade. The things to verify are the ones signed by Anthropic's release workflow: the `tunnel-client` image, the proxy image named `tunnel-gateway`, and the Helm chart.